**Wrong key or missing scope? Reading the status code**

A script that pulls Claude Academy enrollments through the Admin API can be refused for two key-related reasons. Status 401 points at the key itself: it is the wrong kind (Console Admin API key or Developer API key), it has been disabled or deleted, or only part of it was sent. Status 403 with `Missing required scopes. Got: {scopes} Needed: {scopes}` means a scope is absent, so a key that has it must be created. What `GET /v1/organizations/academy/enrollments` needs is a complete, active Enterprise Admin API key holding `read:academy`.